Setup is finished for a chess-club newsletter helper: the Marketplace subscription is active, `roles/claude.user` is granted, and Application Default Credentials work. Its developer now wants the smallest Python script that proves Claude answers.

With `ANTHROPIC_GOOGLE_CLOUD_PROJECT` and `ANTHROPIC_GOOGLE_CLOUD_WORKSPACE_ID` exported, this one Messages API call to Claude Models on Google Cloud (Anthropic managed) does it, using the beta `AnthropicGoogleCloud` client:

```python
from anthropic import AnthropicGoogleCloud

client = AnthropicGoogleCloud()

message = client.messages.create(
    model="claude-opus-5-6",
    max_tokens=1024,
    messages=[{"role": "user", "content": "Hello, Claude"}],
)
print(message)
```

The model ID `claude-opus-5-6` selects Claude Opus 5.6. One warning comes with it: any customer with a zero data retention (ZDR) arrangement should confirm that the arrangement applies to Claude Opus 5.6 before calling that model.